**Claude Code's Desktop setting and Claude Science**

**Desktop**, a setting in **Organization settings > Claude Code**, has to stay on for members of a Team or Enterprise organization to run Claude Science code directly on a Mac, Windows PC, or Linux computer. It is needed in addition to the Claude Science settings **Remote Control** and **Members' computers**. Some organizations can't run code directly at all, and HIPAA organizations are among them.